Receiving 40 activities after asking for 100 does not mean a client has reached the end of the Activity Feed in Anthropic's Compliance API. The signal to stop is `has_more` turning `false`, and it can still be `true` on an underfilled page. Entries arrive newest first, with equal `created_at` timestamps ordered by activity ID. The requested page size is the `limit` value, which goes up to 5,000 and is 100 by default.